Before connecting her payroll system, an operations manager named Beatriz wants to know exactly which calls the monthly close makes and which figures it uses. Her moving company pays its people through Gusto.

The month-end-prep skill in Anthropic's Small Business plugin makes two Gusto reads.

The first is `list_payrolls` with `include=totals`, filtered on `check_date` within the month. The list may also carry `pay_period.start_date` / `end_date`, but the filter is the check date. The fields used are `totals.gross_pay`, `totals.employer_taxes`, `totals.employee_taxes`, `totals.net_pay` and `check_date`.

The second is `list_contractor_payments`, with `start_date` and `end_date` set to the first and last day of the month and `group_by_date=true`. From it the skill uses `total.wages` and `total.reimbursements`.

These totals are read so that the month's payroll can be checked against the payroll expense recorded in the ledger.